A tool that writes files receives whole file bodies as parameters, so the calls themselves can take up much of a transcript, alongside the results. Context editing, the Claude API beta (`context-management-2025-06-27`) that prunes stale content, can remove both. Its strategy for old tool results is `clear_tool_uses_20250919`, and it additionally clears the parameters of the `tool_use` blocks when the optional `clear_tool_inputs` is set to `true`. The entry in `context_management.edits` then reads:

```json
{"type": "clear_tool_uses_20250919", "clear_tool_inputs": true}
```